## Code review: three plugin entries in a Claude Code marketplace file

A teammate proposes these entries for the `plugins` array of `.claude-plugin/marketplace.json`, the file that defines a Claude Code plugin marketplace. Each entry's `source` says where Claude Code fetches that plugin.

```json
"plugins": [
  { "name": "formatter", "source": "plugins/formatter" },
  { "name": "deploy-helper", "source": { "source": "github" } },
  { "name": "lint-tools", "source": { "source": "npm", "package": "../lint-tools" } }
]
```

**On `formatter`:** This relative path needs the `./` prefix. On Claude Code v2.1.285 or later, `claude plugin validate` rejects it with `Invalid string: must start with "./"`. Only two forms may skip the prefix: the value `"."`, and a bare name under `metadata.pluginRoot`. This value is neither, so please change it:

```json
{ "name": "formatter", "source": "./plugins/formatter" }
```

The path resolves from the marketplace root, which is the directory that contains `.claude-plugin/`.

**On `deploy-helper`:** The `github` type is known, but the object leaves out `repo`, which that type requires. A missing required field, or one of the wrong type, keeps the object from matching its type, and the validator answers `Invalid input`. Add `repo`.

**On `lint-tools`:** An `npm` source can't have `..` in its `package` value. This entry will also fail with `Invalid input`, so replace the value with one that has no `..`.

**Before merging:** A clean validation run isn't enough for approval. Errors can still surface when a plugin is installed or loaded, for example when Claude Code fails to fetch its `source`. Please install all three plugins after the fixes and report the result.